# Memo to a new teammate: where the types end in the Anthropic Python SDK

You asked when it makes sense to leave the typed methods in our Claude API code. Think of three levels, and start at the first.

**Level one: the documented API.** Methods such as `client.messages.create` are typed on both sides. Nested request parameters are `TypedDict`s, and what comes back is a Pydantic model. Your editor can complete names and show documentation for each. If you use VS Code, change `python.analysis.typeCheckingMode` to `basic` and type errors will be flagged.

**Level two: a typed method plus something extra.** When a call needs a value that the SDK's types don't list, pick the request option that matches where the value travels: `extra_query` for a query parameter, `extra_body` for a body field, `extra_headers` for a header. These options take precedence over a documented parameter that has the same name, so for security reasons only trusted input belongs in them.

**Level three: no typed method at all.** The client has HTTP verb methods, including `client.get` and `client.post`, that reach undocumented endpoints:

```python
import httpx2
from anthropic import Anthropic

client = Anthropic(max_retries=5)

response = client.post(
    "/foo",
    cast_to=httpx2.Response,
    body={"my_param": True},
)

print(response.json())
```

Here `/foo` stands in for the real path and is passed first. `cast_to` receives `httpx2.Response`, and the payload goes in `body`. Client options are respected on these calls, which means the `max_retries=5` setting above governs this POST as well.